**Long MCP tool names before Claude Code v2.1.292**

A single overlong MCP tool name could fail whole requests in older Claude Code releases. Prior to v2.1.292, a tool whose full name (such as `mcp__<server>__<tool>`) passed 128 characters still went out to the API, which refused each request carrying it. Newer versions omit the tool and let the server's other tools run. On the older releases, the message was `API Error: 400 ... tools.N.custom.name: String should have at most 128 characters`.